**No field for limiting how often the agent asks**

A SQL-tuning assistant is being rebuilt as a long-running agent. Its developer wants to cap the number and length of second opinions, and looks for the knobs known from the Messages API.

The advisor, a model consulted mid-turn for guidance, exists on two surfaces: as a server tool on the Messages API, and as the `advisor` setting in Claude Managed Agents (beta). They differ in configuration and delivery.

The Managed Agents setting has no `max_uses`, `max_tokens`, or `caching` fields. It takes `type` and `model` only:

```json
{ "type": "enabled", "model": "claude-opus-5-6" }
```

Advisor-side prompt caching is automatic there, and consultations count against a session budget if one was set at session creation. Advice arrives through thread events rather than `advisor_tool_result` blocks, so the client listens for `agent.thread_message_received`. Managed Agents on Amazon Bedrock has no advisor models.